**We'd love Claude Code policy to vary by who's logged in and what state the laptop is in. A static JSON file can't do that. Is there something dynamic?**

Yes, the managed setting `policyHelper`. It names an executable that you deploy, and that program computes the managed settings when Claude Code starts. Because the policy comes from code, you can derive it from device posture, identity, or a remote service instead of a fixed file.

Claude Code runs the helper before it accepts the first prompt and treats the settings the helper emits as the managed settings for that session. The key is Managed scope, read from the macOS plist, the Windows HKLM registry, or the managed settings file. Plan for errors: if the startup run fails, Claude Code refuses to start.